```bash
python -c "import anthropic, httpx2; print(anthropic.__version__)"
```

This command is a verification step for an environment where the `anthropic` Python SDK 1.x is installed. It imports the SDK together with `httpx2`, the maintained fork of `httpx` that 1.x uses as its HTTP layer, and then prints the installed SDK version. A successful run shows that both packages import correctly.